"How Lovable vibecodes production software at scale" was a session at Code with Claude given by Fabian Hedin, who is Cofounder and CTO of Lovable. In it, Hedin walked through the systems that Lovable built so that it could run Claude reliably at consumer scale. Lovable is a platform on which non-developers ship production software, and the talk covered the engineering behind keeping Claude dependable in that setting. A recording of the session was made available.